An engineering manager is weighing whether Claude could do real work on his team's developer guides or could only comment on text that someone pastes in. What matters to him is reach: whether it can find the right page among many, change it, and get the change out.

The Claude marketplace listing for Promptless, a documentation plugin, describes three abilities that Claude gains once Promptless is connected. Claude can search across every page of the documentation. It can read content and edit it directly. It can also ship changes. By the listing's account, then, the work runs from locating a page through to delivering the revision, and it happens inside the conversation. These abilities depend on first connecting Promptless to Claude, which starts from the listing's "Add to Claude" button.